**Q: Can anyone with an Azure subscription use Claude Mythos Preview on Microsoft Foundry?**

No. Claude Mythos Preview is a research preview, and on Microsoft Foundry it is available to invited customers. Anthropic has a page about it at https://anthropic.com/glasswing.

Be careful not to mix it up with the numbered Mythos models on Foundry. Claude Mythos 5.2 (`claude-mythos-5-2`), Claude Mythos 5.1 (`claude-mythos-5-1`) and Claude Mythos 5 (`claude-mythos-5`) are listed as limited availability and are hosted on Anthropic only, not on Azure. For Claude Mythos models, Foundry requests should authenticate with Microsoft Entra ID tokens.